A network operations lead asked Claude Cowork to "write up the shift" without saying what to cover, how to lay it out or where to send it. She wants to know how to phrase the on-call handoff request properly.

Three elements make the prompt work. First, she names every source: pages, customer-support escalations and deploys. Those are the three things that wake the next person up, and listing all of them means nothing falls between systems. Second, she specifies the fields for each item: status, cause and what to watch. That triplet is what the next shift needs to triage at 2am, and the brief comes back already shaped that way. Third, she says where the output goes: saved to the folder for the record and posted in #oncall so the next engineer actually sees it.